**Receiving caption and transcription text in a Windows Zoom app**

To be told when transcription text or a manually typed caption arrives, an app on the Zoom Meeting SDK for Windows attaches a listener to the caption controller. The Zoom plugin's example in anthropics/knowledge-work-plugins gives its listener class, `ClosedCaptionControllerEventListener`, a pair of lambdas: one receives (text, speakerId) for transcription, and the other receives (text, senderId) for manual captions. Registration counts as successful only if the returned `SDKError` is `SDKERR_SUCCESS`; otherwise the example prints an error and returns. The registering method is `IClosedCaptionController::SetEvent()`.

```cpp
// g_captionListener is the ClosedCaptionControllerEventListener*
SDKError err = g_captionController->SetEvent(g_captionListener);
if (err != SDKERR_SUCCESS) {
    std::cerr << "Failed to set caption listener: " << err << std::endl;
    return;
}
```